**Q: I was told that a DMCA counter-notice means agreeing to a federal court's jurisdiction, and that it's a real commitment. True?**

True, as the `/ip-legal:takedown` skill in Anthropic's anthropics/claude-for-legal repository describes it. The skill notes that a counter-notice consents to federal court jurisdiction in the claimant's district, or in a designated district for non-US subscribers, and it adds the warning: "This is not a formality." The point shapes its `--counter` mode, which drafts §512(g)(3) counter-notices. Readiness for the federal-jurisdiction admission is confirmed before drafting, and a checkpoint called the loud gate covers that admission and the perjury statement before any final output is written.